Versions under `slab/` and `safeguards-data/slab/` in a customer-held Amazon S3 bucket for Enterprise Frontier Safeguards (EFS) can disappear through lifecycle expiry, but a direct request to delete one permanently is refused no matter who sends it. The refusal targets the action `s3:DeleteObjectVersion` with the principal `*`. Emptying the bucket therefore takes a preparatory step: first remove the responsible statement from the bucket policy. In the Terraform setup file, that statement's `Sid` is `NobodyHardDeletesSlabVersions`.